Omar handles procurement for an engineering consultancy and has calls booked with three suppliers of AI agents. His security colleagues told him to ask about controls, but he doesn't know which ones to raise.

Anthropic's on-demand webinar "Secure the Advantage: A CISO's Guide to Agentic AI" names what it calls "the governance primitives that matter" for agentic AI, that is, the basic controls for systems able to act on their own. There are four: scoped permissions, egress control, telemetry routing and admin-paced rollout. According to Anthropic, the session covers what good looks like in practice for these controls and the questions to ask vendors. Omar can watch it before his calls; the featured speaker is Jason Clinton, Anthropic's Deputy CISO (chief information security officer).